Fatima develops a Model Context Protocol (MCP) client and keeps writing special cases. Three large servers her users connect to each tame their long tool lists in a similar but incompatible way, and her client cannot take proper advantage of any of them.

The MCP Progressive Disclosure Working Group names this situation directly: different servers are implementing similar features, but the lack of standardization limits clients' ability to leverage them effectively. Its response is to support reference extensions of varied organization strategies, for example grouping, tool-search and code-mode. It backs several because many organization mechanisms are emerging and it may be too early to select one canonical pattern.

Fatima can find detailed descriptions of each strategy, including prior art, examples and discussion links, in the group's GitHub repository, modelcontextprotocol/progressive-disclosure-wg, which also houses the experimental extensions.